**Q: Should I get the MCP tunnel running on Docker Compose first and deal with our forward proxy afterward?**

Reverse that order. If your network has a forward proxy, set it up before the Claude Enterprise MCP tunnel install. There are two exceptions. You can skip the step if you already did it for this install, or if you're following "Add a host," which adds one more host beside a running Docker Compose install by copying the first host's files.

Watch the release version as well. If you built images for the forward proxy on a different release from the one that you verify with cosign, build them again on the verified release.